Editing a Claude prompt for translating product listings raises a practical problem: without a stated goal and a test, nobody can show that version two beats version one. Anthropic's recommended order begins with a clear definition of success criteria, some empirical means of testing against them, and a first draft prompt. Only with those three in hand does a developer start the work of improving the draft, which is prompt engineering.